Having hit a 400 on a thinking-off request, a developer reads the end of the Claude API's message, "or enable thinking," and wonders which value to send. Taking `thinking` out of the request satisfies it, and so does replacing `{"type": "disabled"}` or `{"type": "between_tools"}` with `{"type": "adaptive"}`. Both routes lead to one mode, adaptive thinking, which is what the phrase stands for in these error messages.